The grader has returned `needs_revision` on a draft dataset, and a developer wonders whether to tell the agent to continue. In Claude Managed Agents (beta) the answer is no. Once `user.define_outcome` has set a rubric-graded goal, the agent works by itself until the outcome is `satisfied`, reaches `max_iterations_reached`, is marked `failed` or is `interrupted`. A `user.message` in the middle of an outcome is an optional way to nudge direction, and it should not be used as a "keep going" prompt.